**My Python dispatcher for Claude tool calls has two failure cases: bad input and a tool name it doesn't know. Do they need separate handling?**

Both can simply raise. In a hand-written Claude API loop, the `except` branch around the dispatcher converts any exception into a `tool_result` with `is_error` set, which Claude then receives:

```python
def run_tool(name, tool_input):
    if name == "create_calendar_event":
        if "attendees" in tool_input and len(tool_input["attendees"]) > 10:
            raise ValueError("Too many attendees (max 10)")
        return {"event_id": "evt_123", "status": "created",
                "title": tool_input["title"]}
    raise ValueError(f"Unknown tool: {name}")
```

For each `tool_use` block `block` in the response, the loop does this:

```python
try:
    result = run_tool(block.name, block.input)
    tool_results.append({"type": "tool_result", "tool_use_id": block.id,
                         "content": json.dumps(result)})
except Exception as exc:
    tool_results.append({"type": "tool_result", "tool_use_id": block.id,
                         "content": str(exc), "is_error": True})
```